"This connector has no bill-write path, so the entries are exported for keying in" is the kind of sentence skills in Anthropic's small-business plugin should write: a single line giving the gap and the workaround without mentioning a rival vendor. "Xero is read-only here, better if QuickBooks is mid-migration" is a ranking and is the kind to avoid. Real gaps include MYOB lacking a cash balance, read-only ledgers being unable to post journals, and Zoho Books lacking a bill object, bank feed and report endpoints. The guidance comes from `shared/connector-neutrality.md`.